Support teams use a knowledge-base builder that has Claude write help articles in one long run. The product's developer caches the prompt. After a stretch with a lot of new text, the continuation records another cache write, even though the cache had not had time to expire.

One possible cause is the lookback window of prompt caching. The builder relies on Resumable Messages (beta), where a resuming request continues a paused turn and the earlier output becomes part of the prompt. That added output can leave the last cache write outside the lookback window, and the result is another write.

Expiry is a separate route to the same symptom: a 5-minute cache can lapse during a long response. Cost projections for long article runs should make room for an extra write from either cause.